Colleagues in a Team or Enterprise organization on Claude may be able to see four things about a fellow member: their username, their account name, their photo, and any artifacts they have shared in that organization. Leaving Public profile turned off doesn't prevent this, because it holds even for a private Claude profile. The profile and username features are an Ultra plan beta.